Changing `thinking` or `tool_choice` between two Claude Messages API requests, while leaving `model`, `system` and `tools` the same, has no dedicated reason type in prompt cache diagnostics. A difference in such prompt-affecting parameters is reported under `unavailable`, the `type` that `diagnostics.cache_miss_reason` takes when the API cannot provide a diagnosis. That value describes the diagnosis only. It signals no failure of the request, which the API handled in the normal way.